The `low` effort setting on the Claude Platform is a stronger lever for speed than time signals are. Time signals here means two changes: telling an agent that time matters and showing it the elapsed time on every request. Anthropic measured those changes on a single Claude Opus 5.5 agent at `medium` effort. Dropping effort to `low` saved more time and more cost than they did, and it also gave up more score.